**Q: I'm new to this and designing the page where users approve Claude's access to my MCP server. Is there anything I have to show about where they're being sent afterward?**

Yes. On that OAuth consent screen, display the hostname of the redirect URI clearly. The redirect URI is the address the user returns to after approving, and the MCP authorization spec requires that its hostname be shown.

The spec also recommends an extra warning when the only registered redirect URIs are loopback addresses such as `localhost` or `127.0.0.1`. The reason is that any local process can bind a port and claim to be the client. This matters for Claude connectors because Claude Code signs in through a loopback redirect, while the hosted Claude apps use `https://claude.ai/api/mcp/auth_callback`.